**Q: My client supports MCP, so it must display MCP Apps too, yes? A colleague's client shows the interactive UI, and I expected mine to behave the same.**

Supporting the Model Context Protocol doesn't guarantee that. MCP Apps, the feature that lets servers return interactive HTML interfaces such as forms and dashboards for rendering in the chat, is an extension to the core MCP specification. Host support for it varies by client, so one client may render an app while another doesn't. The MCP client matrix lists the clients that support MCP Apps, and it is the place to check for yours. Claude Desktop is one example of a host that renders them.